**Q: Edge case for the MCP Inspector's load thresholds: I want zero tolerance for failures. If one call in a huge run fails and the displayed rate rounds down, does it slip through?**

No. `--load-max-error-rate` doesn't use the rounded `errorRate` field from the summary. It checks the exact share of failed calls, which is `toolErrors` plus `errors`, over `requests`. So `--load-max-error-rate 0` fails on a single failure and exits `10`.

```bash
mcp-inspector --cli <server> --method tools/call --tool-name search \
  --tool-arg query=mcp --load --load-requests 1000 --load-max-error-rate 0
```

For all of the load thresholds, a value equal to the threshold passes. A run with no failures passes a limit of `0`, and a p99 of exactly 250 ms passes `--load-max-p99 250`.